**Q: Suppose three problems come up in one morning and the fix for each needs the same cell. I heard the `daily-production-report` skill in Claude for Manufacturing won't merge those fixes into one plan. True?**

True. The skill proposes schedule moves per significant exception, not for the day as a whole. When several exceptions each need a move and those moves interact, its `reschedule-scope.md` file tells Claude to "say that they interact and stop" instead of composing them into a schedule.

The file's sample wording covers your case: "These three exceptions all want cell B. Individually each move works; together they conflict, and untangling that is a scheduling decision rather than something I can check. Here are the three moves separately, with the conflict named." Resolving the conflict is left to the scheduler.